Structured outputs extend to the Mythos and Fable model families on Claude Platform. The feature, which is stable, makes a response follow the JSON schema that the developer sends with the request. Four Mythos models support it: `claude-mythos-preview`, `claude-mythos-5`, `claude-mythos-5-1` and `claude-mythos-5-2`. Three Fable models do as well: `claude-fable-5`, `claude-fable-5-1` and `claude-fable-5-2`.